A product operations developer needs a mockup that a designer attached to a claude.ai chat, and he wants to fetch it from a shell script instead of asking the designer to resend it.

The Compliance API for Claude Enterprise downloads it by ID. He calls Get chat messages, takes the `id` from the message's `files` array, and uses a Compliance Access Key with the `read:compliance_user_data` scope:

```bash
curl --fail-with-body -sS \
  "https://api.anthropic.com/v1/compliance/apps/chats/files/claude_file_01UaT9wBcDfGhJkLmNpQrSv7/content" \
  -H "x-api-key: $ANTHROPIC_COMPLIANCE_ACCESS_KEY" \
  -H "anthropic-version: 2026-10-21" \
  --output "dashboard_mockup_v1.pdf"
```

The response streams the content that claude.ai stored for the file, and `--output` names the saved copy. If he later wants a spreadsheet that Claude created through tool use, its ID is in the `generated_files` array. For such an ID he replaces `files` in the path with `generated-files`.